**A source install of Anthropic's CLI for Go users**

Developers with Go 1.26.11 or newer can get Anthropic's Claude API command-line tool from source. One detail to check is the output location, `$(go env GOPATH)/bin`, which has to appear in the shell's `PATH`. The first line below performs the install, and the second is needed only when the directory isn't on the `PATH` already:

```bash
go install github.com/anthropics/anthropic-cli/v2/cmd/ant@latest
export PATH="$PATH:$(go env GOPATH)/bin"
```

The installed binary is the `ant` CLI.